A medical director wants to see, requirement by requirement, whether a patient's records support a request. Step 5 of the Intake & Assessment subskill in the Prior Authorization Review skill (anthropics/healthcare repository) has Claude take each coverage criterion, search the extracted clinical data for supporting evidence, assign a status of MET, NOT_MET or INSUFFICIENT, and document the specific evidence and a confidence. The skill's example record looks like this:

```python
{
    "criterion_number": 1,
    "criterion_text": "Imaging findings suggest need for tissue diagnosis",
    "status": "MET",
    "evidence": [
        "1.2cm RUL nodule on CT",
        "Growth from 8mm to 12mm over 6 months",
        "PET-CT SUV max 4.2 (metabolically active)"
    ],
    "notes": "Growth pattern highly suspicious for malignancy",
    "confidence": 95
}
```

The `evidence` field is a list, so several findings can back one criterion. The recommendation that follows is a draft requiring review by appropriate professionals.